A `requires_action` idle as the newest status event means that a reconnecting Claude Managed Agents client (beta) keeps going. The same is true of any idle that has a `user.message` or `user.define_outcome` event after it in the history. A `terminated` session overrides both and ends the attempt. Going on has two parts: answer the calls that are still waiting, then read the new stream. The C# SDK represents this stop reason as `BetaManagedAgentsSessionRequiresAction`, found in an idle event's `StopReason.Value`.